Four tool names sharing the prefix `ZohoMCP_` appear together on a Claude marketplace listing: `ZohoMCP_listTools`, `ZohoMCP_getSchema`, `ZohoMCP_getFeatures` and `ZohoMCP_executeTool`. They make up the tool list shown for Zoho Sign, the MCP connector that, by the listing's account, lets AI assistants handle document signing workflows using natural language.